Sofia, a support engineer, uses Claude Desktop to work with files on her computer, and her team also connects AI applications to Sentry. A new hire asks her where each of those connected programs actually runs.

Both are servers in the Model Context Protocol (MCP), meaning programs that provide context, but they run in different places. When Claude Desktop launches the MCP filesystem server, that server runs on the same machine because it uses the STDIO transport; this is commonly called a "local" MCP server. The official Sentry MCP server runs on the Sentry platform and uses the Streamable HTTP transport, so it is commonly called a "remote" MCP server. Sofia can tell the new hire that the filesystem server is on her computer and the Sentry server is on Sentry's platform.